**The animated backdrop stays still: what to check first**

Suppose a Claude Code mod should draw a moving, GPU-computed backdrop in the Desktop app's Code tab, but only its static `Svg` picture appears. Several things can cause this, and one of them stops all shaders regardless of how they are written, so it comes first: reduced motion. The fix has two parts and applies only to someone who doesn't rely on that preference. Switch it off at the system level, and choose **System** for the **Motion** option, which is under **Settings > General** in the Desktop app.